**Minimum GKE version for self-hosted Claude Managed Agents?**

The constraint comes from the GKE Agent Sandbox add-on, which is how GKE supplies the Agent Sandbox controller that the install requires. That add-on needs GKE 1.35.2-gke.1269000 or newer, which is higher than the general Kubernetes 1.30 prerequisite.

There is a second version to know: 1.36.3-gke.1767000. On any GKE version before it, your install uses the add-on's `v1alpha1` API, and an automatic GKE upgrade can break your sandboxes. A cluster between those two versions therefore meets the minimum but carries that upgrade risk.